Eight new students are joining an immigration clinic this term, and their supervising attorney worries that each will form a different picture of how the clinic operates. In the legal-clinic plugin of Anthropic's claude-for-legal repository, the cold-start-interview skill addresses this by writing the clinic context to one file:

```
~/.claude/plugins/config/claude-for-legal/legal-clinic/CLAUDE.md
```

The skill tells Claude to include the sections `## Who's using this` and `## Available integrations` in that file. Every other legal-clinic skill reads from it, and so does every student who onboards by running `/ramp`. Because the attorney's interview answers are recorded once in this CLAUDE.md, the students and the skills all work from the same understanding of how that particular clinic operates.